For working with legal matters from Claude, one marketplace integration lists `create_matter`, `get_matter`, `get_matter_creation_schema` and `join_matter`. It pairs `add_matter_status_message` with `delete_matter_status_message` for status messages, and it offers `create_matter_legal_note` and `delete_legal_note` for legal notes. These eight tool names come from LawVu, which calls itself the legal operating system for in-house corporate legal teams.